`BetaClaudeTagBundleTarget` is the return type of the Claude API's beta Claude Tag Attach Bundle endpoint. A Bundle Target stands for one Bundle attached to one Slack channel or one Slack workspace. It comes in two forms, `BetaClaudeTagSlackChannelBundleTarget` and `BetaClaudeTagSlackWorkspaceBundleTarget`. The set is open: more types of target can be added.